**Can this organization automate its Claude Tag setup in Slack?**

Only Claude Enterprise organizations can manage Claude Tag in Slack through an API. For a team that wants to script that work, the first thing to confirm is therefore that its organization is on Claude Enterprise. The second is that it accepts a beta feature, since each request has to carry `anthropic-beta: experimental-claude-tag-2026-10-21`. The interface with those two conditions is called the Claude Tag API.